Attendance at a furniture retailer's AI workshops keeps dropping, and the staff who do come treat the sessions as a box to tick. The human resources partner running them wants a format people will care about.

Anthropic's Enterprise AI Transformation Guide for Retail urges retailers: "Don't overlook the power of experiential learning." One format it names is the hackathon, an event where teams compete to build solutions. The guide says hackathons inject energy into what could feel like mandatory training, because when teams compete to solve real business problems using AI, learning happens organically. The HR partner could pick actual problems from the business, form teams, and let them compete to solve those problems with AI.